**We already run Splunk. Can it show us what Claude Enterprise is costing us, or is it only security logs?**

It covers both. Splunk, a Cisco Company, has an integration that ingests four kinds of Claude Enterprise data: audit, usage, cost, and spend-limit data. It collects them through the Claude Compliance API, the interface that security and compliance platforms use to read Claude activity, together with related Claude APIs.

The events arrive CIM-normalized, and the integration includes ready-made detections and dashboards. Those dashboards serve security auditing, governance, and usage and spend analytics. On Claude Enterprise, your organization's Primary Owner has to enable the Compliance API before you create an access key and follow Splunk's setup guide.